Why would a PHP helper throw a `TypeError` on a valid message object after an upgrade to the Claude API SDK for API version `2026-10-21`? Messages are now instances of one of three role classes, and none of them counts as a `MessageParam`. Any parameter or return type that still names `MessageParam` therefore fails, and an `instanceof MessageParam` test comes out false. Listing the three classes as a union type repairs the signature:

```php
function send(UserMessageParam|AssistantMessageParam|SystemMessageParam $message): void {}
```